From roughly 20 minutes down to 6-10 minutes is the change in review time that Anthropic reported on October 15, 2026. The company described it as about 3x faster, said it applied to most reviews, and used the research preview as the point of comparison. The figures belong to Code Review, the Claude Code feature that reviews pull requests, as it stood when it became generally available.